**Questions and answers on self-hosted Managed Agents workers**

*What is the release status?* Self-hosted sandbox workers, the processes that claim Claude Managed Agents sessions and run their tool calls on your hosts, are a beta feature. The header is `managed-agents-2026-04-01`, and the supported platforms are the Claude API and Claude Platform on AWS.

*Does Managed Agents qualify for zero data retention (ZDR)?* In general it does not. The sole exception is self-hosted Managed Agents under Legacy ZDR.

*How long do transcripts last?* Sessions hold state, and a session's transcript persists until you delete it.

*If I build a worker directly on the Environments Work endpoints, may it run every tool call it sees?* No. The session's permission policy determines which tool calls are allowed, and your worker runs only those.

*How do tool results get back to the session?* Each one is returned as an event. The two event types are `user.tool_result` and `user.custom_tool_result`.

*What else does a hand-built worker have to handle?* It takes on the SDK workers' job. Among other duties, that means acknowledging every work item it claims, sending heartbeats and downloading the agent's skills. When the work finishes, the worker stops the item.

*Is there code to learn from?* The worker source in each SDK serves as a reference. Look in `src/anthropic/lib/environments` for Python, `src/lib/environments` for TypeScript, and `lib/environments` for Go.